**Leftover OAuth tokens after a late revocation retry**

One day is the window for retrying a profile-wide revocation, sent with `user_profile_id`, that failed with `503` in the Claude Platform OAuth beta. A later retry does shut down connections that are still active. However, it skips what remains of connections ended by the interrupted call, including their OAuth tokens. Cleaning those up requires revoking by individual connection, using the IDs your app stored. That form of request has no deadline for a retry after a `503`, and its parameter is `connection_id`.